# Forum answer: "Why won't my bot open the README I asked for?"

> My Messages API app gives `claude-opus-5-6` only the web fetch tool. "Summarize this article:" plus a link works. "Read the README for our SDK" fetches nothing.

Your two prompts differ in one respect: the first carries a URL. The model fetches when a request points at a specific page, and a link in the conversation or in a previous tool result gives it a target. A resource that is only named, whether a README, an article, a pricing page or a documentation section, has to be located first. That requires the web search tool to be enabled alongside web fetch. Add web search, or have users paste the link.

Even with both tools on, general-knowledge and open-ended questions that reference no page, such as "What are best practices for REST API design?", are answered directly.

Once Claude can find URLs by searching, you may want to bound where it goes:

```json
{
  "type": "web_fetch_20250910",
  "name": "web_fetch",
  "max_uses": 10,
  "allowed_domains": ["example.com", "docs.example.com"],
  "url_sources": {"client_tool_results": {"type": "none"}}
}
```

`allowed_domains` confines fetching to the listed domains. Its opposite, `blocked_domains` (for example `["private.example.com"]`), names domains never to fetch, and the two cannot be combined. The `url_sources` value shown rules out URLs that appear only in results from your client-side tools.

Leave some room in `max_uses`, the per-turn fetch limit. Failed fetches count against it, and when Claude calls web fetch directly beyond the limit, the `web_fetch_tool_result` is an error carrying `max_uses_exceeded`.